Luis manages paid advertising for an outdoor-gear wholesaler and has a spreadsheet of existing customers. He wants to target ads at those people on Google and Meta, and one of his Meta audiences is out of date.

The deepline-ads-audiences skill in the Deepline plugin, available through the Claude marketplace, covers both needs. Deepline's listing says it matches a customer list against first-party records, meaning records the business collected itself, and then creates Google Customer Match or Meta Custom Audiences. It can also replace an existing Meta audience. Luis could use it to build a Google Customer Match audience from his list and to swap out the stale Meta audience. The replacement option is listed for Meta audiences specifically.